**Is a clean tunnel client log the end of verification?**

No, one step is still open. An operator who has routed a Claude Enterprise MCP tunnel through an HTTP forward proxy, found the route names in the `relay authenticated` lines and seen no `at capacity` message has confirmed that Anthropic accepted the connect token. Whether the stack runs on Docker Compose or Helm, the last thing to do is test the tunnel with a tool call.